The RainFocus connector gives Claude four ways to look up the attendees of a RainFocus-powered event: by name, by email, by company, or by custom attribute. Its Claude marketplace listing says attendee lookups are live from the event and need no CSV export. Use of the connector requires a RainFocus account with Integration Suite access and a configured MCP Profile, RainFocus's OAuth-secured connection for AI agents.